A coffee roaster's sourcing agent should weigh each importer's quote before requesting the next one. The developer reaches Claude through Amazon Bedrock and had penciled in Claude Sonnet 5.6.

Reasoning between tool calls is interleaved thinking, part of adaptive thinking. On Amazon Bedrock it is available through the Messages API on these models:

- Claude Sonnet 5.5 and 5
- Claude Opus 5.5, 5, 4.8 and 4.7
- Claude Haiku 5.5
- Claude Fable 5.1 and 5
- Claude Mythos 5.1 and 5

Claude Sonnet 5.6 isn't listed for this platform, so Claude Sonnet 5.5 is the newest Sonnet version to pick. Claude Haiku 4.5 has interleaved thinking in beta, and only with the deprecated extended thinking. Amazon Bedrock (bedrock-runtime) is a separate platform with its own model list.